Jarred Sumner, co-founder of Bun and a Member of Technical Staff at Anthropic, used Claude Code to migrate Bun from Zig to Rust. Anthropic's July 16, 2026 code migration article reports that the port produced a million lines of code in less than two weeks, with 100% of Bun's existing test suite passing in CI (continuous integration) before merge. Nineteen regressions surfaced after merge, and all had been fixed. The Rust port shipped inside Claude Code in June.